Sofia is a consultant whose clients keep Claude Code plugins on different git hosts: an SSH server, Azure DevOps, and GitLab with deeply nested groups. She wants to know which addresses she can paste as they are.

`claude plugin marketplace add` adds a marketplace, a place plugins are installed from, and creates a `git` source for these forms:

* `user@host:path[.git][#ref]`, cloned over SSH
* An `http://` or `https://` URL that ends in `.git[#ref]` or contains `/_git/`, including Azure DevOps URLs
* `https://github.com/owner/repo` or `https://gitlab.com/namespace/project`, or the same over `http://`, cloned after Claude Code appends `.git`

Nested subgroups on `gitlab.com` are cloned as well:

```bash
claude plugin marketplace add https://gitlab.com/group/subgroup/project
claude plugin marketplace add https://example.com/repo.git
```

Any other `http://` or `https://` URL is fetched as a `marketplace.json` instead of cloned.